**Q: ZDR and HIPAA both show "Not eligible" for dynamic workflows. Are those two statuses really identical, or is there fine print?**

The status is the same, but the fine print differs. For dynamic workflows, the beta feature in Claude Managed Agents that lets an agent write and run multi-agent programs, zero data retention (ZDR) is "Not eligible" with one exception: self-hosted Managed Agents under Legacy ZDR. HIPAA is "Not eligible" with no exception listed, and that status applies to all Managed Agents sub-features. Keep the two apart when you read them, because the self-hosted exception belongs to the ZDR status only and nothing comparable appears for HIPAA.